A script that tags products for an online furniture store can't find resources the developer knows exist. She suspects it is signed in as the wrong identity, and she has been printing environment variables one by one to guess.

The `ant` CLI answers directly with `ant auth status`. It shows which credential source was selected: API key environment variable, OAuth sign-in, federation, Google Cloud, or profile. It also lists the active profile, the workspace the active token is scoped to, and the configuration directory paths.

```text
Active profile:  default
Config dir:      ~/.config/anthropic
Profile config:  ~/.config/anthropic/configs/default.json
Credentials:     ~/.config/anthropic/credentials/default.json

Credentials
  (active) * Profile (user_oauth) [via active_config]       sk-ant-oat01-EXA...
...

Workspace
  (active) * Workspace                                      wrkspc_01... (Engineering)
```

Rows marked `(active)` are the winners. In this output, an OAuth profile supplied the credential and the workspace is Engineering, which would explain missing resources if she expected a different workspace.